**No background job needed: replying to a call on the spot**

Running work in the background suits a test suite that takes minutes, but a tool that finishes instantly can simply be answered right away. With the Claude Messages API, the steps are short. The application finds Claude's call in the response, where it appears as a `tool_use` block, and runs the tool. It then sends the output back in a `user` message. The block that the application formats to hold that output, as its reply to the call, is a `tool_result` block.